# Timeline: selected Claude Code additions from 2.0.65 to 2.0.73

This timeline follows Claude Code, Anthropic's agentic coding tool for the terminal, through five releases, oldest first.

**2.0.65.** Users gained a way to switch models in the middle of writing a prompt. The shortcut was alt+p on Linux and Windows, and option+p on macOS. The status line input, meaning the data passed to the status line, started to include context window information.

**2.0.68.** Support for enterprise managed settings arrived. The release note directed customers to contact their Anthropic account team to enable the feature.

**2.0.70.** A new field named `current_usage` joined the status line input. It built on the context window information from 2.0.65 and enabled accurate calculations of context window percentage.

**2.0.72.** Claude in Chrome was released as a Beta feature. Paired with the Chrome extension at https://claude.ai/chrome, it lets users control their browser directly from Claude Code.

**2.0.73.** Forking a session could now use a custom session ID. Three flags are combined for this: `--session-id`, `--fork-session`, and either `--resume` or `--continue`. The two variants look like this:

```bash
claude --resume <name> --fork-session --session-id <id>
claude --continue --fork-session --session-id <id>
```